**Q: Can we port our computer use code to the new toolset now, while production stays on Claude Fable 5.1, or must both changes land together?**

You can port first. Claude Fable 5.1 accepts computer use in two forms: the `computer_toolset_20260801` toolset, and the earlier `computer_20251124` tool, which requires the `computer-use-2025-11-24` beta header. Because the toolset already works on Claude Fable 5.1, the tool migration doesn't have to wait for the model upgrade.

The opposite order fails outside Amazon Bedrock. Claude Fable 5.2 and Claude Mythos 5.2 return a 400 `invalid_request_error` for any request that declares `computer_20251124` on other platforms, so an integration there has to be on the toolset by the time it runs on either model. On Amazon Bedrock, both models also accept the earlier tool.